A developer who needs to screen user-generated text, and who expects to adjust the rules and try variations, can put the whole moderation policy inside a Claude prompt. The categories and the rules for each one are spelled out there, which keeps customization and experimentation simple. Alex Albert demonstrates this design in the Claude Cookbook, in a recipe titled "Building a moderation filter with Claude" that was published on March 3, 2024.